# Worked example: updating Claude Desktop after an early automatic copy

Priya uses Claude Desktop on third-party (3P). The app's automatic copy, which brings in data stored on the computer under an earlier third-party configuration, ran on her laptop on a version older than 5.1231.0. Her administrator has left the automatic copy on and has turned on Design and Slides. She now updates to 7.37095.0.

A copy made on 5.11492.0 or later brings projects, live artifacts, and other migrated items together with the sessions. Priya's copy predates that, so it omitted some items or brought them differently. The update leaves what already arrived unchanged, but it fills several gaps.

- **Pins and groups.** At the first start on 5.1231.0 or later, the app brings her projects' sidebar pins and her custom groups of sessions.
- **Live artifacts.** Because the automatic copy is still on, earlier versions of her live artifacts arrive too. Projects, scheduled tasks, and instructions come by this route only for someone who had no earlier sessions, and Priya had some.
- **Export data.** She once imported a Claude Desktop export with **Import as my own**. With the copy still on, 5.11492.0 or later brings that export's projects and scheduled tasks. The tasks are off, so she turns on the two she wants.
- **Designs and slide decks.** These come at the first start on 7.37095.0 or later, again because the copy is on, and appear under **Artifacts**.

A few sessions are still missing, so she brings them in with step 2 of the import wizard.